A beekeeping association has Claude fill in PDF entry forms for its honey show, and a volunteer keeps finding bad values after the forms are printed. The developer already owns a script that checks the field values, but she runs it by hand afterwards.

The check belongs inside the Agent Skill, the instructions in a `SKILL.md` file that Claude reads when the task calls for them. She can write it as a feedback loop, in which Claude runs a validator, fixes the errors it reports, and repeats. This pattern greatly improves output quality.

```markdown
1. Edit `fields.json` to add values for each field
2. Run: `python scripts/validate_fields.py fields.json`
3. If it reports errors, fix them and run it again
4. Fill the form only when no errors remain
```

Step 3 creates the loop, because every correction is followed by another validator run before Claude moves on.